Six tools come with the Claude marketplace connector that gives AI tools access to Intercom customer data. A pair of them is named for contacts, `search_contacts` and `get_contact`, and another pair is named for conversations, `search_conversations` and `get_conversation`. The remaining two are simply `search` and `fetch`. Together they make up the tool list shown for the Intercom MCP Server on claude.com.